Two analysts at an insurance broker share identical settings. On one laptop, code that Claude runs in a chat downloads a Python package; on the other, it can't. Their desktop administrator finds that the second laptop missed several app updates.

The version explains it. In Chat in Claude Desktop on third-party (3P), network access for the advanced file analysis sandbox, the isolated local VM where Claude runs code, requires Claude Desktop 2.42304.0 or later. Once a device updates from an earlier version, sandbox commands can reach the hosts in `allowedEgressHosts` with no configuration change, and this holds for existing conversations too.

The administrator should review that list before updating. Hosts listed for web fetch become reachable by commands, unless an entry opens the host to web fetch alone. By default those commands run without an approval prompt.